**`onSessionJoin` as the point to start a Zoom cloud recording**

`onSessionJoin` is the delegate callback to wait for before starting a cloud recording with the Zoom Video SDK for Windows. The Zoom plugin's cloud recording guide (anthropics/knowledge-work-plugins) says that a recording which doesn't start is caused by the session not being fully joined. Its fix places the start call inside the callback, where `recordingManager` points to the example's `RecordingManager` wrapper:

```cpp
void onSessionJoin() override {
    // Safe to start recording now
    recordingManager->StartRecording();
}
```